Model inference and the tokens for browser sign-in travel to the same place when Claude Desktop on third-party (3P) uses the Claude API as its inference provider. Exchanging a token, renewing it, and revoking it all go to the host that also receives conversation content for inference. A network team that prepares the perimeter firewall for Claude API devices covers both purposes with one hostname entry, `api.anthropic.com`, over HTTPS on port 443.